**Context cost** is a field in the Claude Code plugin details pane for plugins in Anthropic's official marketplace. It gives two token estimates. **Every turn** is what the plugin adds to each message you send, and **When invoked** is what its skills and agents add once Claude loads them. Open the plugin from the **Marketplaces** tab in `/plugin` to see the estimates. The pane can also show **Last updated** for official-marketplace plugins.